The my-company-context.md reference in the Common Room plugin (Anthropic's knowledge-work-plugins repository) lists five ways to gather context about the user's own company, in this order:

1. Fetch the `Me` object.
2. Look up the company in Common Room.
3. Search the web.
4. Check the session context, meaning the current conversation.
5. Ask the user once.

The context gathered is what the company sells, its ideal customer profile and its competitive positioning.